Mei, a consultant automating account setup for a client, holds the organization's admin key and wonders why it will not work for changing which workspaces belong to a sign-in rule. The Claude API's beta endpoints that add, list and remove the workspaces of a federation rule do not accept Admin API keys at all. They require an OAuth access token with the `org:admin` scope, and that token has two possible origins. The first is a login command that requests the scope:

```
ant auth login --scope org:admin
```

The second is a workload identity federation (WIF) rule. A token from either origin satisfies the requirement for the `POST`, `GET` and `DELETE` calls under `/v1/organizations/federation_rules/{federation_rule_id}/workspaces`, so Mei sets the key aside and uses such a token.